Priya leads QA at a logistics company where Claude Code now does much of the routine coding. Her old sign-off meetings reviewed software before release, but last week someone rewrote a prompt and nobody could say whether the agent's work had slipped.

What she needs is an eval suite. An eval is a task prompt plus the checks that define an acceptable result, and Claude Academy's AI-native SDLC playbook calls evals the AI-native equivalent of stage-gate QA. In practice, the suite runs whenever the agent's configuration changes. When a new model is swapped in or a prompt is rewritten, its results show whether the agent still does the work to the same standard.

Running on every change is not the only option. Depending on the use case, some teams may prefer to run the evals offline on a set cadence.